**Credential Secrets in a Helm install of the MCP tunnel stack**

When an MCP tunnel in Claude Enterprise is compromised, the response includes deleting the credentials that its install stored. The purpose is to keep a new install from using the old certificate authority (CA) again. The engineer does this after the tunnel is archived and the stack is stopped, and uses the cluster context and name that belong to that particular install.

On Helm, the credentials live in Kubernetes Secrets:

| Secret | Contents |
| --- | --- |
| `mcp-tunnel` | The CA and server certificate that setup stored |
| `tunnel-connect` | The connect token |
| `tunnel-setup` | The setup token |
| `tunnel-ca` | A CA that you supplied |
| `tunnel-tls` | A server certificate that you supplied |

These names are a starting point. Replacing a connect token or your own CA changes the name of the Secret, so list what is in the namespace:

```bash
kubectl -n mcp-tunnel get secrets
```

Identify `mcp-tunnel` and every Secret that you created for a token, a CA, or a certificate. Then edit the first command below so that it names all of them, and run both commands:

```bash
kubectl -n mcp-tunnel delete secret mcp-tunnel tunnel-connect
kubectl -n mcp-tunnel get pods,secrets
```

The second command is the check. Its output should contain nothing from this install, with one exception: on Argo CD, finished renewal pods of the `mcp-tunnel-cert-renew` CronJob can stay. An install that was given another install name uses that name in place of `mcp-tunnel` in these commands.